A senior accountant keeps the general ledger in NetSuite, builds reconciliations in Excel, and finds the currency rates in a shared Google Drive folder. Moving data among the three by hand eats his first day of close, and he is unsure which links Claude Cowork needs for an intercompany reconciliation.

Three Cowork connectors, set up under Customize → Connectors, each cover one part. NetSuite pulls GL (general ledger) detail and intercompany subledgers directly from the system of record. Microsoft 365 builds the recon workbook in Excel with working formulas, tie-outs and a JE (journal entry) upload tab. Google Drive, which is optional, reads the FX rate sheet and the prior-period recon from the shared close folder. He connects NetSuite and Microsoft 365, then adds Google Drive because that is where his rates live. He controls the permissions and access.